**Q: I'm writing one "no thinking" toggle for several Claude models. Is there a setting that works on all of them?**

There isn't, so branch per model in your Claude API code:

- **Claude Opus 5:** `thinking: {type: "disabled"}` works only at effort `high` or lower. Combined with `xhigh` or `max`, it returns a 400.
- **Claude Sonnet 5.5:** `disabled` returns a 400. Send `{type: "between_tools"}` at effort `high` or below instead.
- **Claude Opus 5.5:** thinking can't be disabled, and effort is the only control.
- **Claude Opus 5.6:** thinking is always on.
- **Claude Sonnet 5.6:** thinking can't be turned off, and `between_tools` returns a 400.

For those last three models, the toggle has nothing valid to send, so hide it.